**Work item secret: what custom launchers must forward**

The work item's secret is a value that a Claude Managed Agents self-hosted worker needs when its session uses memory stores (beta on the Claude API). A work item is what the worker claims in order to handle a session. The obligation falls on setups in which your own code starts the worker: that code forwards the secret to the worker. It sits among the requirements for memory in self-hosted sandboxes, next to a memory-capable worker, a POSIX filesystem, and a writable `/mnt/memory`.